Describing an application aloud while it is built in real time, and pointing at a problem on a shared screen so that an agent can fix it, were two medium-term projects at one AI coding company, known as voice coding and screen sharing. Mobile and desktop application capabilities were in development for the near term. These were Emergent's plans when Anthropic published its case study of the company.